**Q: Does every Entra sign-in flow for Claude Desktop on Microsoft Foundry need "Allow public client flows"? And does a Conditional Access block on device codes rule out in-app sign-in entirely?**

No on both counts. The browser flow of Claude Desktop on 3P (third-party) with Microsoft Foundry, chosen by setting `inferenceFoundryAuthFlow` to `browser`, completes sign-in without **Allow public client flows**. The device-code and broker flows are the ones that need that setting enabled on the Entra ID app registration.

Conditional Access policies that block the device-code authentication flow do not apply to the browser flow. In it, the user signs in on the Microsoft page in the default browser with no code to enter. The app registration needs the redirect URI `http://127.0.0.1/callback` for this flow.